A site reliability engineer found the typo that broke his Claude Code cloud environment's setup script and corrected it. His open session still lacks the tools the script should have installed, and last night's automated run never started either.

The two cases need different actions. For ordinary cloud sessions, he starts a new session after fixing the cause, so that the setup script runs again.

The overnight job is a cloud scheduled task, the Claude Code feature that automates work on a schedule, via API call, or in response to GitHub events. When the thing that failed to start was a run of such a task, he doesn't start a new session. He opens the task's detail page and clicks **Run now**.